Three plans had preview access when Anthropic first let Claude create and edit files on September 9, 2025: Max, Team and Enterprise. Pro was not in that first group, and Anthropic told Pro users that access would arrive in the coming weeks. The word Max in that launch post is broader than today's plan name, since an editor's note explains that references to Max from before October 30, 2026 cover what are now both Max and Ultra. The feature in question is Claude's file creation.